**The part revision setting in Claude for Manufacturing**

The part revision setting, recorded during Claude for Manufacturing onboarding, states where a part's revision lives. It takes one of three values:

- a named field, for example `custitem_revision`
- the item-ID suffix with its pattern, for example the letter after the last hyphen in `PN-10047-A`
- not in the ERP, meaning it is on the drawing only

Two things read the setting: the revision hard stop in `supplier-quote-request`, and the `quote-build` skill. The plugin's skills are instructed never to infer the suffix pattern on their own.